The data-explorer template belongs to the playground skill in Anthropic's Playground plugin, which creates interactive single-file HTML explorers called playgrounds. Its subject is data and query building. SQL, APIs, pipelines, and regex are the areas it covers. It is one of four templates in the skill, alongside design-playground, concept-map, and document-critique.